**How do I run scan-plugins without storing an API key?**

Use Workload Identity Federation (WIF). In the scan-plugins action from anthropics/claude-plugins-community, setting `anthropic-federation-rule-id` to a WIF rule ID of the form `fdrl_...` makes the action mint a GitHub OIDC token and exchange it for a short-lived access token, so no static key is involved. Three other things become required: `permissions: id-token: write` on the calling job, `anthropic-organization-id` (your org UUID), and `anthropic-service-account-id` (`svac_...`). Leave `anthropic-api-key` unset on this path.

```yaml
permissions:
  contents: read
  id-token: write
steps:
  - uses: anthropics/claude-plugins-community/.github/actions/scan-plugins@<PINNED-SHA>
    with:
      anthropic-federation-rule-id: fdrl_...
      anthropic-organization-id: <org-uuid>
      anthropic-service-account-id: svac_...
```